Software a plant wrote for itself and never documented can be reached through a read-only database view (Tier 4) or a scheduled export (Tier 7), and the customer's own developer is likely the only dependable authority on how it works. A system that runs on-prem behind a firewall and cannot be reached from outside gets the scheduled export, with no design that assumes a VPN the customer has not accepted. This routing is part of the instructions the `custom-connector` skill gives Claude in Anthropic's Claude for Manufacturing plugin.